Try to permanently delete an object version under `slab/` and the request is denied, even though S3 Object Lock isn't enabled. The denial comes from the bucket policy, which also turns away requests lacking TLS. The same bucket is versioned, closed to public access, and set to `BucketOwnerEnforced`, meaning ACLs are off. These are the settings applied by the setup file for customer-owned storage, part of the Enterprise Frontier Safeguards beta.